Written agreements with promoters, the surveys or questionnaires that underlie ratings, and backup that substantiates material claims of fact all belong in an adviser's retained records. So do copies of each advertisement and of communications about advice given or about receiving or disbursing funds or securities. The SEC compliance checklist in Anthropic's Claude for Financial Advisors plugin, a snapshot as of July 2026, lists these items under Rule 204-2 on books and records.